Reliable tool use, context management, writing and running code, and computer use once needed heavy scaffolding around a model. Within the space of a year these abilities, along with others left unnamed, had become part of the model. That claim comes from the description of a session at Code w/ Claude 2026, Anthropic's Code with Claude event, where the year meant is the one leading up to the session. The session was titled "The expanding toolkit".